**Which thinking blocks can be dropped safely**

Take five thinking blocks from separate turns of a conversation with Claude Sonnet 5.5. Replaying blocks 3 to 5, 1 to 3, or 2 to 4 passes the Claude API's check, while omitting only block 3 fails blocks 4 and 5. A reorder fails as well. Following a compaction block, front removal begins with the oldest thinking after it, and adjacent blocks within one turn are treated as one. On every model with preserved thinking, which validates replayed reasoning, what remains must be a contiguous window of the originals.